**Decision guide: which date window does data-consolidate use?**

The `data-consolidate` skill in the Claude for Manufacturing plugin joins export files with ERP and maintenance (CMMS) connector data, and every run needs a date window. The skill's instructions to Claude settle the window case by case.

**Does the folder hold months of daily files?** Do not read them all. Let the user choose between the latest drop and a named date range, then state which was used.

**Is the folder empty or missing, or are there no files at all?** With a user present, ask once for the date window and run connector-only, scoping the pull to that window. An unattended run (Chain 3, triggered host-side) has nobody to ask, so it takes the production-day range from the `## Plant context` block. In both cases, say that the window was chosen and was not inherited from a file.

**Do the sources' windows overlap only in part?** Give the overlap in dates and present exactly two named options: (1) narrow the join to the overlap, or (2) wait for the next export and re-run. Announcing "I've scoped every total to August" would be a decision the user did not make. Label every total as scoped to the window, whichever option is taken.

**How wide should the connector pull be when files exist?** Match the file exports. Pulling NetSuite, Infor M3 or a CMMS over a wider period creates Class 7 mismatches, one of the skill's eight mismatch classes, out of nothing.

**Which rows does narrowing affect?** Activity records alone. Later skills need open commitments, which are retained by status, and reference history, which is retained by a lookback. `reference/join-keys.md` defines the three kinds under *Date windows by entity*, and the report names the kind applied to each tab.